A catering company's menu planner asks Claude to draft menus, and the operations lead wants one timeline that runs from "plan wedding menu" down to the work on Anthropic's side. OpenTelemetry tracing with the Anthropic TypeScript SDK produces that chain. A span is one timed unit of work, and spans can contain other spans. When the SDK is called while one of the application's own spans is active, three levels link up: the application span contains the SDK span, and the SDK span contains the Claude API span. This is how API spans join the planner's traces.

```typescript
import { trace } from "@opentelemetry/api";

const tracer = trace.getTracer("menu-planner");
await tracer.startActiveSpan("plan_menu", async (span) => {
  try {
    await client.messages.create({
      model: "claude-opus-5-6",
      max_tokens: 1024,
      messages: [{ role: "user", content: "Draft a wedding menu" }],
    });
  } finally {
    span.end();
  }
});
```

Nesting relies on a registered context manager such as `AsyncLocalStorageContextManager`.